`installationPreference` is the Java and PHP SDK spelling of `installation_preference`, the field that sets an organization-owned plugin's installation setting in the Claude Enterprise Plugins API. The same two SDKs write `organization_installation_preference_inherited`, which shows whether the plugin follows its marketplace's default, as `organizationInstallationPreferenceInherited`. The C# and Go SDKs capitalize the first letter as well, giving `InstallationPreference` and `OrganizationInstallationPreferenceInherited`.